If a Team or Enterprise admin under the limit leaves the 11 restricted email-sending, calendar, automatic-reply, and Teams messaging tools in Claude's Microsoft 365 connector untouched, users keep approving every use. When the limit is lifted, on or after December 9, 2026, each unset tool moves to Always ask, except where the entire connector is Blocked. HIPAA-enabled organizations sit outside these changes to default blocks and limits. No notice reaches them, and the Always allow limit stays in place even after a first-time install or an admin's Always allow setting.